**Tracking the life of a conversation**

Dele is adding an activity timeline to a tutoring app. He wants entries for sessions opening and closing, students submitting prompts, turns ending or being interrupted, and the model being swapped. Guessing these moments from the chat text has proved unreliable. The TypeScript Agent SDK offers hooks, which are callbacks tied to named events, and its `HookEvent` type gives the names he can use.

The session, prompt and turn events in `HookEvent` are `SessionStart`, `SessionEnd`, `Setup`, `UserPromptSubmit`, `UserPromptExpansion`, `Stop`, `StopFailure`, `Interrupt`, `Notification` and `MessageDisplay`.

Compaction and model changes each have a pair of events: `PreCompact` with `PostCompact`, and `PreModelSwitch` with `PostModelSwitch`.

The inputs add detail for his timeline. `SessionStartHookInput` has a `source` of `"startup"`, `"resume"`, `"clear"`, `"compact"` or `"fork"`, and `UserPromptSubmitHookInput` includes the `prompt` string.